**Which effort levels allow no-thinking mode on Opus 5?**

*Our config lets users pick effort and toggle thinking independently. Which combinations must I block for Claude Opus 5?*

Block two: thinking off with effort `xhigh`, and thinking off with effort `max`. The Claude API returns a 400 error for both. Claude Opus 5 accepts `"thinking": {"type": "disabled"}` only when `output_config.effort` is `high` or lower, so this Messages API pairing is valid:

```json
"thinking": {"type": "disabled"},
"output_config": {"effort": "high"}
```

When a user selects `xhigh` or `max`, omit `thinking` or send `{"type": "adaptive"}`, which are equivalent on Claude Opus 5. The toggle needs a different rule for Claude Opus 5.5, Claude Opus 5.6 and Claude Sonnet 5.6, where `disabled` returns a 400 at every effort level.